Confidentiality under your Agreement with Anthropic governs the zero data retention (ZDR) eligibility list, the CSV file used to check which of your customers ("end customers") are eligible. It sets two limits: use the list only to check eligibility, and share it only with people inside your organization who need it for that work. The comparison itself happens on your systems, with your own tools or the matching script from your account team, and end-customer names don't go to Anthropic for this check.